**Older projects and the remote session filter**

*Question:* A project is a project, right? My filter on the Compliance API's cloud session list works for our newer projects and returns 400 for the older ones, so I assume it's a bug.

*Answer:* That behavior is by design. The `project_ids[]` filter on the Claude Compliance API's `GET /v1/compliance/apps/sessions/remote` takes only IDs of projects in the new projects experience. A classic project's ID returns a 400 `invalid_request_error`:

```text
project_ids[] does not take this kind of project yet. Each session names its project in claude_project_id.
```

For a classic project, call the endpoint without `project_ids[]` and keep the sessions whose `claude_project_id` matches. Be aware that the unfiltered list leaves out some sessions, so this workaround may not return everything.